`async_tools` is an optional argument of `anthropic_beta_deployment` in the Anthropic Terraform provider. It controls whether the agent can keep working and respond to messages while its tool calls run, and it applies to each session created from the deployment. A new deployment defaults to `disabled`. With `enabled`, the request gets a 400 if a model that the agent can use does not support async tools. Removing the attribute keeps the current value, so turning async tools off requires setting it to `disabled`.